On a conference organizer's event page, the headings barely stand apart from the body text, and he wants to tell Claude how to fix that. The example prompt `<use_interesting_fonts>`, from Anthropic's article "Improving frontend design through Skills" (November 12, 2025), gives rules for combining and scaling type:

```
Pairing principle: High contrast = interesting. Display + monospace, serif + geometric sans, variable font across weights.

Use extremes: 100/200 weight vs 800/900, not 400 vs 600. Size jumps of 3x+, not 1.5x.

Pick one distinctive font, use it decisively. Load from Google Fonts.
```

The guiding idea is that high contrast creates interest. Weights should sit far apart, 100 or 200 against 800 or 900 rather than 400 against 600, and sizes should jump by three times or more rather than 1.5 times. The prompt also asks Claude to commit to one distinctive font loaded from Google Fonts.